The General Legal connector for Claude, from the law firm General Legal, provides eight tools:

- `confirm_upload`
- `download_contract`
- `list_contracts`
- `list_deals`
- `list_thread_messages`
- `reply_to_thread`
- `start_deal`
- `upload_document`

The connector is listed in the Claude marketplace and is used to submit contracts for attorney review and to get redlined documents back.